Kenji has his bot's C++ code written but no build file. He needs to know which language standard to choose and which libraries to link.

The `CMakeLists.txt` in the Zoom plugin's session-join example for the Zoom Video SDK on Linux defines a project called `ZoomVideoSDKBot`. It requires CMake 3.14 and C++17. GLib, which the bot needs because SDK events are dispatched through a GLib main loop, is located with pkg-config. The executable links three things: `videosdk`, the GLib libraries and `pthread`.

```cmake
cmake_minimum_required(VERSION 3.14)
project(ZoomVideoSDKBot VERSION 1.0.0 LANGUAGES CXX)

set(CMAKE_CXX_STANDARD 17)
set(CMAKE_CXX_STANDARD_REQUIRED ON)

find_package(PkgConfig REQUIRED)
pkg_check_modules(GLIB REQUIRED glib-2.0)

target_link_libraries(${PROJECT_NAME}
    videosdk
    ${GLIB_LIBRARIES}
    pthread
)
```

In the full file, `add_executable` comes before `target_link_libraries`, and the guide's prerequisites install `libglib2.0-dev`.